**Plugins buried in the company's one giant repository**

At Kenji's company, every service, app and tool shares a single repository, and the team's plugins occupy a couple of folders inside it. Adding that repository as a plugin catalog fails with `Git clone timed out after 120s`. Kenji, a platform engineer, is about to copy the folders into a separate repository by hand.

Claude Code has an option for this monorepo case. When adding a marketplace, which is a catalog Claude Code installs plugins from, the `--sparse` flag limits the checkout to the directories named in the command:

```shell
claude plugin marketplace add <source> --sparse <paths>
```

Kenji puts the repository in place of `<source>` and the directories he needs in place of `<paths>`. The clone gets 120 seconds by default, and `CLAUDE_CODE_PLUGIN_GIT_TIMEOUT_MS`, set in milliseconds, raises that limit if he also needs more time.